**How does the job end? We brought our own server certificate to a Claude Enterprise MCP tunnel, we're changing the CA that signs it, and I want to know when I can call it finished.**

It ends with revoking the old certificate authority (CA). Once every install serves the new certificate and your tool-call test has passed, ask an Owner (Owner or Primary Owner) to open the tunnel's page from **Organization settings > Tunnels** in claude.ai. Under **Certificates**, they revoke the CA whose fingerprint matches the old one you recorded at the start. No step follows in this procedure.

Don't request the revocation before the test passes. Requests fail immediately on any install that still uses a revoked CA, until an Owner adds it again or you replace it.